**Our receiver has a real public domain and a valid certificate, but it listens on port 4443. Will Anthropic deliver organization webhooks there?**

Port 4443 rules it out. For organization webhooks (beta, Claude API), the endpoint's `url` must use HTTPS on port 443, and its host must be a public domain name; an IP address isn't allowed. You already meet the HTTPS and domain requirements, so expose the receiver on 443 at an address such as `https://example.com/anthropic-webhooks`.

When you create the endpoint through the Admin API under `/v1/organizations/webhooks`, also fill in `enabled_events`. It's an array of strings, and a create request must list at least one event type, for example `["external_key.failed"]`.